**Structured products and earn offerings in OKX-Global-ATK-Simple, compared**

The OKX connector in the Claude marketplace plugin OKX-Global-ATK-Simple lets users explore yields and terms for two families of products on the OKX crypto exchange. Its listing names them separately.

| Family | What the listing places in it | What a user can explore |
|---|---|---|
| Structured products | Dual Investment | Yields and terms |
| Earn offerings | Flexible savings, on-chain staking, lending | Yields and terms |

The structured family has one named member, while the earn family has three.

The plugin's tool names also fall into groups, marked by a prefix. The `earn_` group holds five tools: `earn_get_fixed_order_list`, `earn_get_flash_earn_projects`, `earn_get_lending_history`, `earn_get_lending_rate_history` and `earn_get_savings_balance`. Two of those names mention lending and one mentions savings, both of which appear among the earn offerings above.

Two other groups have prefixes that differ by a single letter and are easy to confuse:

| Prefix | Tools |
|---|---|
| `dca_` | `dca_get_order_details`, `dca_get_orders`, `dca_get_sub_orders` |
| `dcd_` | `dcd_get_currency_pairs`, `dcd_get_order_state`, `dcd_get_orders`, `dcd_get_products` |

Each of these two groups includes a name ending in `get_orders`. Names referring to currency pairs, order state and products occur under `dcd_`, and names referring to order details and sub-orders occur under `dca_`. Separately from all three groups, the plugin lists a tool called `event_browse`.